**How Claude prepares a 3P update, step by step**

A 3P update is a short team report organized as Progress, Plans and Problems. The 3P updates guide in the internal-comms skill of Anthropic's anthropics/skills repository gives Claude a four-step workflow for producing one.

1. **Clarify scope.** Claude confirms the team name and the time period. It must know the team name before writing, and when the name is not specified it can ask the user directly. The time windows differ by part: Progress and Problems draw on anything between a week ago and today, while Plans draws on anything from today through the next week.

2. **Gather information.** Whenever possible, Claude pulls from available tools. In Slack it looks for team members' update posts, ideally in large channels and with many reactions. In Google Drive it looks for docs by critical team members that have many views. In email it looks for messages with many responses or a lot of relevant content. On the calendar it looks for important non-recurring meetings, such as product reviews. Without access to these tools, Claude can ask the user what to cover. A user may also hand over the content directly, and then the job is mostly formatting.

3. **Draft the update.** Claude follows the guide's strict formatting rules.

4. **Review.** Claude checks that the update is concise, taking 30–60 seconds to read, and that it is data-driven.